No errors in the logs, yet an actuarial study tool's owner suspects that a few answers weren't produced with the thinking setup she configured. All of those answers came from a backup model.

Her requests use server-side fallback (beta, Messages API), which retries a refused request on another model. Settings don't always carry over. If the fallback model lacks the requested effort level, thinking type or fast mode, it uses its own default, and the API raises no error. The request succeeds, so error monitoring shows nothing.

To find the affected answers, look for a `fallback_message` entry in `usage.iterations`, which means that a fallback model ran. It answered if `stop_reason` isn't `refusal`. For more control, she can replace `fallbacks="default"` with up to three tested models from the requested model's permitted fallback models.